To learn which files were generated during a Claude API call made with `client.messages()`, Java code starts at a response block and works inward. The entries that hold `.fileId()` come from `.content()` on a bash result block. That block comes from `r.content().bashCodeExecutionResultBlock()`, and `r` comes from `block.bashCodeExecutionToolResult()`. The Anthropic Java SDK has another result accessor that the same code should also check on this non-beta path:

```java
block.codeExecutionToolResult()
```